**What to do with `mcp_tool_listing` on the next turn**

Keep the `mcp_tool_listing` block in the conversation history. It is the MCP connector's record of the tools that a Model Context Protocol (MCP) server returned, and it appears in Messages API responses under the `mcp-client-2026-09-15` or `mcp-client-2026-11-21` beta header. To continue, return the assistant message without edits and repeat the same beta header on the new request. The API then works from the recorded list and does not query the server for its tools again.